Someone adapting a `curl` request that used an API key has to change more than the secret when switching to an `ant` CLI login. API keys travel to the Claude API in `x-api-key`, and nothing else goes in that header. An access token obtained through `ant auth login` is a different kind of credential and is presented as a bearer token. The `x-api-key` line is therefore replaced by an `Authorization` header, written as `Authorization: Bearer <token>`.